A warehouse robot scheduling assistant is about to try a Claude API capability that has not left beta. Its Ruby developer knows the capability's dated name but has two doubts: which method accepts it, and whether one name can be passed as a bare string.

The Anthropic Ruby SDK takes beta names through the `betas:` argument, which is valid only on `client.beta` methods. It is not valid on the non-beta path, so a call written as `client.messages.create` has to become `client.beta.messages.create`. The value is an array of strings, here with a single entry. Task budgets on Claude Opus 5.6 serve as the example:

```ruby
response = client.beta.messages.create(
  model: :"claude-opus-5-6",
  max_tokens: 16000,
  output_config: { task_budget: { type: :tokens, total: 64_000 } },
  tools: scheduling_tools,
  messages: history,
  betas: ["task-budgets-2026-03-13"]
)
```

Calls in the assistant that need no beta can stay on `client.messages.create`.